Part 6 of the ip-legal cold-start interview, Brand protection, is optional and applies only to trademark work; Claude is told to skip it if the user does not practice trademark. The interview belongs to the ip-legal plugin in Anthropic's claude-for-legal repository. Part 6 asks for watched marks (or "none — reactive only"), watch jurisdictions (US, EU, UK, or global via a watch service), the watch service (Corsearch, CompuMark, internal review of new TM filings, or none) and the monitoring cadence (weekly, monthly, quarterly or on-demand). Answers go in `## Brand protection`.